# Architecture decision record: waiting-state signals for a coding assistant

**Status:** accepted

**Context.** The assistant streams from the Claude API and lets users choose Claude Opus 5.6 or Claude Opus 4.8. Users want two things while Claude reasons: a description of the current work and a sense of how much reasoning has happened.

**Decision 1: describe the work with thinking titles on Claude Opus 5.6.** Summaries on Claude Opus 5.6 and Claude Sonnet 5.6 reach the client after the reasoning has ended, too late for a waiting state. Thinking titles, requested with `display: "titles"` in place of summaries, show what Claude is working on.

**Decision 2: show the amount with estimated token counts.** Sending the `thinking-token-count-2026-05-13` beta header adds `estimated_tokens` to `thinking_delta` events, and the interface sums those values into a counter. The feature is in beta, and the counter is labeled approximate.

**Decision 3: hide the counter where estimates don't arrive.** The combination of model and `display` value determines availability.

| Model | `display: "summarized"` | Any other `display` value |
| --- | --- | --- |
| Claude Opus 5.6, Claude Sonnet 5.6 | Estimates | Estimates |
| Other models, such as Claude Opus 4.8 | No estimates | Estimates |

A session on Claude Opus 4.8 with summaries turned on therefore shows no counter.

**Decision 4: keep estimates out of cost tracking.** The per-user spending page reads billed tokens from `usage`. The `estimated_tokens` values are approximations of reasoning tokens and feed the progress counter only.

**Consequences.** The interface needs one lookup on model and `display` before it renders the waiting state.